`renderExistingParticipants()` is the Zoom plugin's fix for joining a Zoom Video SDK web session mid-session, where existing participants' videos do not render automatically. Run after joining, it waits 500 ms, loops over `client.getAllUser()`, and attaches and appends video for every user whose `bVideoOn` is true, skipping the current user.

```javascript
async function renderExistingParticipants() {
  await new Promise(resolve => setTimeout(resolve, 500));

  const users = client.getAllUser();
  const currentUserId = client.getCurrentUserInfo().userId;

  for (const user of users) {
    if (user.bVideoOn && user.userId !== currentUserId) {
      const element = await stream.attachVideo(user.userId, VideoQuality.Video_360P);
      document.getElementById(`video-${user.userId}`).appendChild(element);
    }
  }
}
```